If **Never** doesn't appear while you create a Developer API key in the Claude Console, and you can't choose a preset or custom date beyond a certain length, this is how the Console behaves under an organization's maximum expiration policy. Under that policy, each new key's expiration must fall within the maximum, whether it comes from a preset or from a date you enter.